**One listed message won't load with my access token**

*Two of the three messages in our Safety Case came back fine. The third, which our app sent with a user profile, returns 404. Did I mistype the ID?*

The ID may well be correct. On Claude Platform, an access token can't read a flagged message that was sent with a user profile, and the beta Safety Cases API answers that request with a 404 error. Retrying with the same `flagged_messages:read` token won't change the result.

Look in the workspace's Case bucket instead. Anthropic writes the message's Transcript file there, provided the workspace has a Case bucket. Separately, some Enterprise Admin API keys can read user-profile messages, though only in some organizations.